**Which bill will our Claude charges land on?**

*I handle accounts payable. Engineering subscribed to Claude Models on Google Cloud (Anthropic managed), and since Anthropic operates it, I assume I'll be reconciling two invoices every month.*

You'll reconcile one. Claude Models on Google Cloud (Anthropic managed) is the Claude API run by Anthropic, but it bills through Google Cloud Marketplace. The charges appear on your Google Cloud bill, and Anthropic doesn't send a separate invoice.

The Marketplace route also matters if your company has a Google Cloud spend commitment. Usage of this offering counts toward that commitment in the same way that your other Marketplace purchases do.